After tweaking his research bot's instructions, a freelance developer reran the same script he used on day one and ended up with two copies of the agent. Which script was he supposed to run?

The Chat SDK × Claude Managed Agents quickstart (`managed-agents/chat-sdk` in anthropics/claude-quickstarts) splits these jobs between two files. `setup/create-agent.ts` does the one-time provisioning of the analyst agent and its sandbox environment. `setup/update-agent.ts` pushes the edited `setup/agent-config.ts` onto the agent that already exists, as a new version.

The matching commands are:

```bash
npm run setup          # once: creates the agent + environment, prints their IDs
npm run update-agent   # after each config edit
```

The IDs printed by setup go into `.env` as `CLAUDE_AGENT_ID` and `CLAUDE_ENVIRONMENT_ID`. Provisioning again makes a duplicate agent, which is what happened to him. Every later change to the model or system prompt belongs to the update path.